**Q: Can I build a list of live Claude Security API tokens by subtracting revocations from creations in the activity feed?**

Not reliably. The Compliance API feed (`GET /v1/compliance/activities`) has `claude_security_access_token_created`, recorded when a user creates a personal access token for the Claude Security API, and `claude_security_access_token_revoked`, recorded when a user revokes one of their personal access tokens for that API.

Some revocations are not recorded, such as those made outside Claude Security. A token with a creation activity and no revocation activity may already be revoked, so your subtraction can overstate how many tokens still work.

```
GET /v1/compliance/activities?activity_types[]=claude_security_access_token_revoked
```